**How do I test sensitivity label blocking in the Claude Office add-ins?**

*Setup's finished on our Enterprise plan. What's a reliable way to confirm it works?*

Prepare two test items: a Word, Excel, or PowerPoint file with a blocked Microsoft Purview sensitivity label that does not apply encryption, and an email with a blocked label that was sent from another account. Give it a few minutes after labeling them, and 15 minutes after any change to the blocked-label list. Then open the file, and select the email in Outlook. In both cases the task pane should show that Claude is unavailable. As a last check, open another document and attach the labeled file in the Claude add-in; the file should not be uploaded.